Phase 5, called Sustain, is the last of five phases in the playbook that Anthropic's forward deployed engineering (FDE) team uses to take an agent from idea to production. It begins once the agent is signed off, and its work is to roll the agent out and keep it working. It contains two steps: step 12, Plan the rollout, and step 13, Maintain the agent. Sustain differs from Phases 1 to 4 in that it does not end until the agent is retired.